Attention's AI sales platform, which runs on Claude, produced two headline efficiency results according to Anthropic's case study. It saved each sales rep 10+ hours per week on manual tasks, and it automated 90% of post-call administrative work. Post-call work here means tasks such as updating CRM fields, writing follow-up emails and logging notes. Customers described the accuracy of the automated work as near-human.